Revnu, the AI growth agent that Claude reaches through the Revnu connector, takes requests written in plain words. Its Claude marketplace listing gives two examples: "get us more customers" and "why aren't signups growing?" According to the listing, Revnu picks up the job with its own memory of the company, the company's ICP (ideal customer profile) and what has worked before. It then does the work and reports back in the conversation.